**Which Claude models can I pair with Agent Skills, and do I have to pass any tools?**

One requirement answers both questions: Agent Skills in the Messages API depend on code execution. Your `model` must be one that supports the code execution tool, and your request must turn that tool on through `tools`. Anthropic's examples use `claude-opus-5-6`. In Python, the relevant arguments to `client.messages.create` look like this:

```python
model="claude-opus-5-6",
container={
    "skills": [{"type": "anthropic", "skill_id": "docx", "version": "latest"}]
},
tools=[{"type": "code_execution_20260521", "name": "code_execution"}],
```

`container.skills` says which Skills Claude can use, and the `tools` line enables the code execution that Skills need. Before switching to another model, check that it is among the models supporting the code execution tool.